API Skills, meaning skills used through the Claude API with the code execution tool (in beta), cannot install additional packages at runtime. Every dependency that such a skill needs must be pre-installed in the container. Claude and Claude Code behave differently: when loading skills, they can install packages from standard repositories, namely PyPI for Python and npm for JavaScript. A skill is a directory of instructions and optional executable code built around a skill.md file.